# Worked example: exporting a plot set with Claude computer use

Meridian, a fictional engineering consultancy, uses a fictional drawing manager called PlotDesk that has no API and no command line. Meridian wants Claude to export today's PDF plot set for project MEG-2026-0142, so it turns to computer use, in which Claude works the windows and buttons from screenshots.

**Setup.** Meridian's Python program calls the Messages API and subclasses the SDK's computer toolset (beta; Python SDK 1.12.0 or later; as of October 2026 on the Claude API and Claude Models on Google Cloud, Google managed). It implements three actions, `screenshot`, `left_click` and `type`. All remaining actions reach the API as disabled. An instance of the class goes in `tools` with the prompt, and the Tool Runner helper repeats the loop until a reply from Claude contains no tool call.

**The run.** Claude asked for seven actions, and the program performed each one, returning screenshots as images.

| Action | Result |
|---|---|
| `screenshot` | Claude finds the PlotDesk window |
| `left_click` | On the Project number field |
| `type` | MEG-2026-0142 |
| `left_click` | On Open |
| `screenshot` | PlotDesk shows Pump Station Replacement, 22 sheets |
| `left_click` | On Export PDF |
| `screenshot` | The status bar reads "Exported MEG-2026-0142_plots.pdf" |

**Approvals.** Meridian passes the instance a `confirm` function, which the SDK calls before each action. Because `confirm` sees an action and its input but not the screen, Meridian lets it approve screenshots automatically and forwards every click and `type` action to an operator who is watching the desktop. In this run, that makes three automatic approvals and four decisions by the operator.